A music-licensing company has a spare cron slot on the same server that executes its agent's shell commands. An engineer proposes running the backlog checker there and exporting the company's main key so that the script can authenticate.

That placement is the thing to avoid in self-hosted Claude Managed Agents (beta, header `managed-agents-2026-04-01`). The server is the worker host, where agent tool calls run, and setting `ANTHROPIC_API_KEY` on it exposes an organization-scoped credential to those tool calls.

The queue statistics endpoint (`GET /v1/environments/{environment_id}/work/stats`) and the stop endpoint (`POST /v1/environments/{environment_id}/work/{work_id}/stop`) accept either the organization API key or the environment key. The recommended arrangement is to call them from outside the worker host with the organization API key, so the checker moves to a separate monitoring machine. On a cloud platform, other credentials replace both keys.